Zero data retention (ZDR) does not extend to Claude Managed Agents, and that includes its webhooks feature (beta, header `managed-agents-2026-04-01`). There is one exception: self-hosted Managed Agents under Legacy ZDR. A session in Managed Agents is a stateful resource, and its transcript remains in place until you delete it.